# Why the old release stays running during upgrade preparation

Some setups of self-hosted Claude Managed Agents need extra work when they move to a new release. The default rule has two halves, and it holds unless a special case states otherwise. The work happens while the old release is still running, and changed settings go only into the new release's files. One Kubernetes case and one Docker Compose case show the halves in practice.

Timing matters most in an upgrade from 0.16.0 or earlier on Kubernetes. That upgrade can permanently delete `/workspace` volumes whose sessions were deleted or were lost in a restore. The sessions are identified from the log of the dispatcher, the component that manages an environment's sandboxes:

```bash
kubectl -n cma logs deployment/cma-dispatcher --since=6m \
 | grep "could not check the claim's session" | grep "403 Forbidden"
```

An operator runs this for every environment, swapping `cma` for the environment's namespace. Each matching line gives a session after `session_id`. Because the dispatcher writes the lines at 5-minute intervals, a missing session means waiting and running the command again. The operator then uses their own Kubernetes tools to copy the wanted files off those volumes before the old release stops.

Agent identity on Docker Compose illustrates the other half. The `agent-identity` directory, home of the key that signs agent tokens, is copied to the new Compose directory with `cp -a`, plus `sudo` when root owns it. The `volumes:` edit is then made again in the new `docker-compose.yml`. This task repeats with each upgrade.